Turning off the native OpenTelemetry tracing in Anthropic's C# Foundry client could be done in code or outside it. When the feature shipped on 2026-10-14 in version 0.8.0 of `Anthropic.Foundry`, part of the Anthropic C# SDK, an application could opt out at client initialization by specifying `OpenTelemetry = false`. The alternative needed no code change: setting the environment variable `ANTHROPIC_OPEN_TELEMETRY=false`.